**Q: Could Claude scale reagent volumes from my protocol? I'm wary of getting numbers I'd have to take on faith.**

You don't have to take them on faith if the skill is written to show its work. Claude Academy's AI Fluency for Scientists (beta) course offers a "bench sheet" as an example of a well-scoped skill, meaning written instructions that Claude opens when a job matches them. Its wording:

```
From this protocol and my number of samples, give the volume of each reagent with 10% extra, and show the arithmetic.
```

The final clause addresses your concern: with the arithmetic laid out, you can check every line. The course also counts it as well scoped because you need it before every experiment, and an AI can read a protocol and scale it.